**Why a plan review can vanish without an error**

When the agent-to-agent review stops happening in the road trip planner quickstart of anthropics/claude-quickstarts, the planner's prompt is the place to look, because weakening it removes the review silently. Neither a user request nor a message from the app starts the handoff to the reviewer. The timing of that message is decided entirely by one part of the planner prompt, titled "Review step".